**`disableDesktopLocalSessions` and `disableSshSavedPasswords` on the local computer**

`disableDesktopLocalSessions` and `disableSshSavedPasswords` in a computer's own Claude Code managed settings began to apply where claude.ai admin settings apply, as breaking changes in Claude Desktop v3.1623.0 (2026-10-20). The first stops Code sessions on that computer from starting or resuming, while sessions already running continue. Its text value "true" was changed to work like the boolean; earlier versions ignored the text. The second keeps passwords that were already saved but neither offers nor uses them. In addition, a managed-settings file that fails to load keeps Code sessions from starting or resuming on that computer until it is fixed.